Empty and leftover fields follow opposite rules in the Open Cybersecurity Schema Framework (OCSF) 1.6.0 mapping for Anthropic Compliance API Security posture activities. If an activity's field is `null` or missing, omit the matching OCSF attribute. If a field has no OCSF attribute to go to, keep it under its Activity Feed name, even when your handler was not written to expect it. The container for those kept fields, `actor.type` among them, is the `unmapped` object.